**Q: Never seen a 529 before. Is that just the Claude API's odd way of saying 500?**

They are separate errors with separate meanings. A 500 carries the type `api_error` and indicates an issue in Anthropic's service. A 529 carries the type `overloaded_error` and means the API is temporarily overloaded.

What they share is that both come from the service side and both are retryable, so sending the request again is a legitimate response to either. Make sure your handling lists 529 explicitly if it matches on individual status codes, because code that checks only for 500 would treat a temporary overload as a permanent failure. Logging the two types separately also lets you tell overload apart from a service issue later.